**Confluence storage format: links, mentions and images**

Storage format is Confluence's XHTML body format, with `ac:` and `ri:` namespaced elements for macros and resource links. Headings, text and lists stay plain HTML. In the patterns from the API reference of the confluence plugin (Anthropic's claude-tag-plugins repository), `<ac:link>` wraps a page, attachment or user reference, and `<ac:image>` wraps an attachment to show it inline.

```xml
<ac:link><ri:page ri:content-title="Other Page" ri:space-key="ENG"/></ac:link>
<ac:link><ri:attachment ri:filename="diagram.png"/></ac:link>
<ac:link><ri:user ri:account-id="ACCOUNT_ID"/></ac:link>
<ac:image ac:width="600"><ri:attachment ri:filename="diagram.png"/></ac:image>
```